Kenji, a solo founder, wants his script-writing app to treat a gadget unboxing differently from a day-in-my-life video. He has opened a blank file to write prompts for Claude and cannot decide where to begin.

The design he is reaching for is a routing workflow, in which input is categorized and then passed to a pipeline specialized for its category. Building one does not begin with prompts. It begins with defining the different types of content the application might need to handle. For a video script generator, the categories might be:

- Entertainment
- Educational
- Comedy
- Personal vlog
- Reviews
- Storytelling

With that list, Kenji's unboxing topic has a natural home under Reviews and the day-in-my-life topic under Personal vlog. The next job is writing one specific Claude prompt for each category.